**Q: Syntax for putting memory next to web search in one Claude API agent? Separate field or same list?**

Same list. Add the memory tool to the `tools` array alongside whatever else the agent uses:

```json
{
  "tools": [
    { "type": "memory_20250818", "name": "memory" },
    { "type": "web_search_20260209", "name": "web_search" }
  ]
}
```

This is the long-running agent pattern: memory plus any other tools. The memory tool persists state across conversations, while the other tools do the work. Memory is orthogonal to them, meaning that adding it doesn't change how they behave. Web search works as it did before, and the same holds if you list bash, the text editor or web fetch beside `memory` instead.